The `output-300k-2026-03-24` beta header allows up to 300k output tokens on the Message Batches API. It is supported for Claude Opus 5.5, Claude Opus 5, Claude Sonnet 5.5, Claude Sonnet 5, Claude Haiku 5.5, Claude Opus 4.8, Claude Opus 4.7, Claude Opus 4.6 and Claude Sonnet 4.6. The supported list does not include Claude Fable 5.2, Claude Opus 5.6 or Claude Sonnet 5.6.